**Q: One of our workflows hops between several desktop apps and ends with someone eyeballing the result on screen. Is anything in Claude Platform built for that?**

Yes, the computer use tool. It operates a full desktop: Claude receives screenshots and issues mouse and keyboard actions, so it can drive any application a human can. That reach makes it the choice for arbitrary GUI interaction that more specific tools can't get to.

Your case matches two of its typical uses, workflows that span multiple desktop apps and visual verification steps. A third is legacy software without an API. Keep in mind that computer use is the slowest option, so prefer a narrower tool wherever one covers the task.